**Troubleshooting: Ruby exceptions and empty results from Claude message objects in SDK v2**

Version 2 of the Claude Ruby SDK uses API version `2026-10-21` and builds each message as an instance of a role class: `Anthropic::UserMessageParam`, `Anthropic::AssistantMessageParam`, or `Anthropic::SystemMessageParam`.

**Symptom: `MessageParam.new` does not accept your hash, or raises `ArgumentError`.** The method takes keywords only, so expand a hash with `MessageParam.new(**hash)`. An `ArgumentError` is raised when `role:` is absent or is not one of the three roles. A valid call returns the role's class, and you can skip `role:` by building that class directly:

```ruby
Anthropic::MessageParam.new(role: :user, content: "Hello, Claude")
Anthropic::UserMessageParam.new(content: "Hello, Claude")
```

**Symptom: a filter returns no messages.** `message.is_a?(Anthropic::MessageParam)` is `false` in v2. Matching still succeeds through `messages.grep(Anthropic::MessageParam)` or a `when Anthropic::MessageParam` branch.

**Symptom: roles show up as `nil`.** For an instance built with `.new`, `message[:role]` is `nil` and `to_h` has no `:role` key. The `role` method still returns it. This change fixes both problems:

```ruby
# Before
typed = messages.select { _1.is_a?(Anthropic::MessageParam) }
roles = typed.map { _1[:role] }

# After
typed = messages.grep(Anthropic::MessageParam)
roles = typed.map(&:role)
```

**Symptom: `NoMethodError` for `clear_at` or `output_config`.** Among the beta message classes, only `BetaSystemMessageParam` defines these two methods. Earlier versions answered `nil` on a user or assistant message, so a loop could call them on every message. In v2, call them on system messages only.